Ricardo runs developer tooling for a logistics company. His group has its own Claude Code plugin that adjusts which instruction files go into the context, and he asks what happens when a built-in feature also adds files: whose list wins?

The feature in question is agents-md, the built-in plugin that loads `AGENTS.md` as project instructions. It works through the `prompt.context` event, which hands a hook the list of instruction files behind `claudeMd` and takes back a changed list for the engine to render.

An organization's prepended plugin on `prompt.context` sits above agents-md and has the last word on the files. If Ricardo's plugin is prepended by the organization and hooks that event, it decides which instruction files are used, including whether the `AGENTS.md` files that agents-md adds stay in.